Getting a functioning Excel dashboard out of Claude, one with live formulas, charts, conditional formatting and interactive elements, has a prerequisite in the app's settings. A user who uploads a CSV of quarterly program metrics and wants a multi-sheet workbook for a board meeting should confirm that prerequisite first. The option to look for is called code execution and file creation, and it needs to be switched on.